Last month, the team running a retailer's pricing agents replaced a leaked key and cut off access to a supplier tool. Now they want to go back to the prior release, whose files are still on disk from before those fixes.

Starting from those files as they are is risky. On self-hosted Claude Managed Agents, an old release's files can bring back access that was since removed, along with an earlier signing key. The key matters for workload authorization grants (beta), where the server signs a short-lived JWT identifying an agent and trades it for an OAuth access token. Whoever holds the signing key can sign as any agent.

The team therefore repeats its changes, both the access removals and the key change, in the old release's files. Those edits come first, and the old release is started only afterward.